**Visual tokens in Claude vision**

A visual token is the unit Claude uses to measure an image sent through the Claude API. Each 28×28-pixel patch of the image costs one visual token, and partial patches at the right and bottom edges count as whole ones because both dimensions are rounded up. The Claude Cookbook zoom tool computes the count in Python like this:

```python
import math

def count_image_tokens(width: int, height: int) -> int:
    """Visual tokens consumed by an image: one token per 28x28 pixel patch."""
    return math.ceil(width / 28) * math.ceil(height / 28)
```

Every Claude model has an image budget expressed partly in these tokens.